**After switching a keypair to another algorithm**

Regenerating a keypair with a new algorithm, such as moving from `ed25519` to `ecdsap384`, leaves the old algorithm and old public key published on the domain. Retrying the `mcp-publisher` login in that state fails, because the MCP Registry (currently in preview) verifies the signature against what is published. The proof record has to be updated first and the login retried second. Where the edit goes depends on the method: publishers using DNS authentication update the TXT record, and publishers using HTTP authentication update the `mcp-registry-auth` file served under `/.well-known/`.